A marketing manager wants Claude to speak up in her campaign channel only when someone mentions it. The engineers down the hall have their own channel and prefer a different arrangement, so a single company-wide rule would suit nobody.

Claude Tag, Claude working in Slack channels on Team and Enterprise plans, handles this channel by channel. Each channel's `Configure` page has a `How Claude participates` choice, which makes Claude Tag either ambient or mention-only there. The manager sets her channel to mention-only, and the engineers make their own choice separately. Written instructions shape the behavior further. If members can't change the setting, because edits are blocked or the channel is Grid-shared and has no `Configure` link, the same choice appears on the Claude Tag admin page.